`mcp_server_id`, `size_bytes` and `destination_confirmed` are optional fields of the Compliance API's `claude_file_exported` activity, and they are set when `export_destination` is "connector". `mcp_server_id` is the tagged ID of the connector, which is an MCP server, that the file was sent to, for example "mcpsrv_01Ab...". `size_bytes` is the exported file's size in bytes. `destination_confirmed` reports whether the destination confirmed that it received the whole file.